**Q: I pulled last month's costs from the Claude Enterprise Analytics API on the 1st, and the total changed a few days later. Bug?**

That's expected. Cost and usage data can be revised until seven days after the end of the month it belongs to. A query on the 1st falls inside that window, so move your final monthly pull to after it closes.

Fresh data also arrives with a delay. Cost and usage figures usually land within about four hours, and occasionally take up to 24. The engagement endpoints, such as users, skills, plugins and connectors, follow a different schedule: they update daily and run roughly one day behind.